**Createanewfilebyimport and Getdocsfileimportstatus**

`Createanewfilebyimport` and `Getdocsfileimportstatus` make up the Import tag of the Zoom Docs API. `Createanewfilebyimport` creates a new file by import, using POST on `/docs/imports`. `Getdocsfileimportstatus` gets the file import status, using GET on `/docs/imports/{importId}/status`, where `importId` identifies the import. The Zoom Docs reference of the Zoom plugin in Anthropic's knowledge-work-plugins repository pairs the endpoints and operation IDs like this:

```
POST /docs/imports                     Createanewfilebyimport
GET  /docs/imports/{importId}/status   Getdocsfileimportstatus
```